`RUNBOOK.md` is a file included with the `zoom-meeting-sdk-android` skill, part of the partner-built Zoom plugin for Claude in Anthropic's GitHub repository `anthropics/knowledge-work-plugins`. The skill lists it under Operations and describes it as a "5-minute preflight and debugging checklist." It applies to the skill's subject, native Android apps that embed Zoom meetings with the Zoom Meeting SDK, and it is separate from the nine numbered files in the skill's "Start Here" list.